A model alias is the short model ID, such as `claude-opus-4-8` for Claude Opus 4.8, that Anthropic recommends for referring to a model in the Claude API. All 18 current recommended models have one. Only Claude Haiku 4.5 also lists a separate dated full ID: alongside its alias `claude-haiku-4-5`, it has `claude-haiku-4-5-20251001`. The Python SDK example below looks up a model by alias through the Models API.

```python
m = client.models.retrieve("claude-opus-4-8")
m.display_name  # "Claude Opus 4.8"
```